Elevator technicians use a field app whose wiring guides are stored with Claude. The backend has two needs: a monthly inventory of all the guides, and a line on each job ticket with the name and size of the one guide attached to it. The ticket already records that guide's ID.

The Claude Files API has a separate TypeScript method for each case. `client.files.list()` goes through stored files, which suits the inventory. `client.files.retrieveMetadata(fileId)` looks up a single file by a known ID, which suits the ticket. Both expose `filename` and `size_bytes`.

```typescript
import Anthropic from "@anthropic-ai/sdk";

const client = new Anthropic();

// Inventory
for await (const f of client.files.list()) console.log(f.filename, f.size_bytes);

// One ticket
const meta = await client.files.retrieveMetadata("file_011CNha8iCJcU1wXNR6q4V8w");
console.log(meta.filename, meta.size_bytes);
```

Both work without a beta header on SDK 0.119.0 or later. Neither Amazon Bedrock nor Google Vertex AI offers the Files API.